If the model is being offered desktop tools that your driver cannot perform in the Anthropic Python SDK's computer toolset (`computer_toolset_20260801`, beta), check whether the driver overrides the hook that wraps or forwards all calls. That hook is `execute`, and a subclass of `BetaAbstractComputerToolset20260801` that overrides it counts as serving the whole set of tools. The fix is to list each unsupported tool as disabled in `configs` when constructing the toolset.

```py
desktop = MyDesktop(
    backend,
    confirm=confirm,
    configs={"zoom": {"enabled": False}, "triple_click": {"enabled": False}},
)
```

`MyDesktop` is the subclass, and `confirm` is its approval callback.